**`Client` failures in the terminal (Claude Code mods)**

`Client` is an element in a Claude Code mod's interface whose region is drawn by a second file that the mod supplies, for animation and pointer input. When that file fails in the terminal, the failure stays local to the element. A dimmed line appears where the `Client` would have been, and everything else that the mod drew remains visible. The line looks like this:

```text
my-mod: Client client/spinner.js: boom
```